Tomás supports a software product whose Claude Workspaces have user profiles attached. A colleague hands him four profile IDs and asks which Workspaces carry them. His first plan is to fetch everything and check each Workspace himself.

A filter on the Claude API's List Workspaces endpoint handles this. With `GET /v1/organizations/workspaces` (beta organization API), the optional `user_profile_ids[]` query parameter returns only Workspaces that have one of the given user profiles attached. The values are user profile IDs of the form `uprof_...`, for example `uprof_01SDCCSbTxrXDpWc1phhtcfK`, and a request may carry at most 10 of them, so his four fit in one call.

Paging is restricted with this filter. The `before_id` cursor, which normally fetches the previous page, isn't accepted. Tomás pages forward only, passing each response's `last_id` as `after_id` while `has_more` is `true`.